The registrant token is the value a Zoom Meeting SDK web app passes as `tk` to `client.join()` when a webinar requires registration. In the Zoom plugin's webinars reference, the app obtains it by first registering the person through the Zoom API with a Bearer access token, sending `email`, `first_name` and `last_name`, and then reading `registrant_id` from the response.

```javascript
const response = await axios.post(
  `https://api.zoom.us/v2/webinars/${webinarId}/registrants`,
  {
    email: 'attendee@example.com',
    first_name: 'John',
    last_name: 'Doe'
  },
  { headers: { 'Authorization': `Bearer ${accessToken}` }}
);

const registrantToken = response.data.registrant_id;
```